**Code review: a Python helper that picks Agent Skills for Claude API requests**

The submitted application code attached every Agent Skill in a company's registry to every request:

```python
def skills_for(task_type, registry):
    return list(registry)  # 26 Skills today
```

**Comment 1: this exceeds the request limit.** The Claude API allows at most 20 Skills per request, and the registry holds 26. Either consolidate narrow Skills into broader ones or route by task type. Routing suits this helper, which already receives `task_type`.

**Comment 2: nothing records the selection.** The Skills API currently offers no usage analytics, so knowing which Skills went into which requests depends on application-level logging.

Revised version (application code only, with no API call shown):

```python
import logging

log = logging.getLogger("skills")
MAX_SKILLS = 20

SKILL_SETS = {
    "reporting": ["formatting-sales-reports", "querying-pipeline-data"],
    "crm": ["updating-crm-records"],
}

def skills_for(task_type, request_ref):
    chosen = SKILL_SETS[task_type]
    if len(chosen) > MAX_SKILLS:
        raise ValueError("more than 20 Skills for one request")
    log.info("request=%s task=%s skills=%s", request_ref, task_type, chosen)
    return chosen
```

**Comment 3: `MAX_SKILLS` is a ceiling and not a target.** The guard catches sets that the API doesn't support, but it can't tell whether a set is too crowded for Claude to choose well. The names and descriptions of all loaded Skills compete for attention in the system prompt, and with too many active Claude might miss the one it needs. Whenever someone appends an entry to a list in `SKILL_SETS`, run the organization's evaluation suite and measure recall accuracy, meaning how reliably the right Skill gets selected. Once performance degrades, that list should stop growing, even if it is well short of 20.